To preview a warning banner, a developer on a music-lesson booking app wrote a seed script that creates a test studio already marked as banned. The Claude API answered with a `400`.

The record involved is a Claude Platform user profile, which the app creates for each end customer. Its `enforcement_status` and `enforcement_actions` fields are set by Anthropic and report restrictions or bans that Anthropic has opened. A create or update request that includes either field gets a `400`, so the script has to leave both out.

The app's own verdict on a studio has a separate home, `external_user_details.account_status`. To record a suspension there, send this body to `POST /v1/user_profiles/{id}`:

```json
{"external_user_details": {"account_status": "suspended"}}
```

That value records the app's decision only and stays separate from `enforcement_status`.